**Keeping a skill intact while sharing its guidance with reviews**

When developers depend on a skill's `!` commands, `$ARGUMENTS`, or links in their Claude Code work, rewriting those parts for pull request reviews would alter the skill for them. The alternative is a separate copy: put the guidance in a file at the repository root, for example `review-api.md`, and have Code Review's root `REVIEW.md` include it instead of `@.claude/skills/api-review/SKILL.md`:

```markdown
@review-api.md
```

Like any include, it is expanded only when `REVIEW.md` is read from a protected branch.